Moving Dart code from `package:matcher` to `package:checks` means swapping uses of `expect`, and of similar functions from `package:matcher`, for the equivalents that `package:checks` provides. Claude users can get a skill for this replacement by adding the Dart and Flutter plugin from the Claude plugin marketplace. The skill that performs the migration is `dart-migrate-to-checks-package`.